**First time handling pop-up dialogs in a browser driver. If I dismiss a bunch, does Claude hear about every one?**

Claude gets detail on three and a number for the rest. In the SDK browser toolset (beta, Python and TypeScript), you report each native dialog your driver dismissed as a `BetaDialogDismissed` entry in `state_changes`. The SDK writes a text line for each of the first three, then a count of any others. With seven dialogs, that's three lines plus a count of four. This text sits outside the `browser_state` block, since a dismissed dialog isn't an API state change.

Check the `message` you report, because the SDK doesn't hide local paths in it.